A human reviewer who asks for a large change or raises a design question on a GitHub pull request may get a reply from PR Steward with no commit attached, because the agent can answer such requests without pushing. For a small, specific request, it tries to make the change and also replies to the comment. PR Steward works on pull requests for Claude organizations on Team and Enterprise plans, where it is in public beta.